**My client launches MCP servers locally from packages. A typo in a package name could run someone else's code. I assume that's purely a package manager problem and not something the MCP community discusses?**

It is discussed: supply chain and provenance are in scope for the Model Context Protocol (MCP) Security Interest Group. The group covers the integrity of locally executed MCP server binaries and packages, and your scenario, typosquatting, is one of the named risks. Unpinned dependencies and unsigned artifacts are named alongside it. The scope also includes how clients can verify what they spawn, which is the client side of your question. To raise a case or follow the discussion, join the `#security-ig` channel on the MCP Contributors Discord.